**User removal: which API keys it disables**

User removal from a Claude Platform organization affects only some of the API keys connected to that person.

Keys that stop working:
- The user's personal keys
- Keys the user created in the Claude Code workspace

Keys that keep working:
- Service account keys, even ones the user created
- Workspace API keys outside the Claude Code workspace

The outcome for each key is decided by its type.